**Q: My TypeScript agent on the Claude Agent SDK asks several clarifying questions in one session. Can I have HTML mockups for the layout question and ASCII-style ones for the rest?**

Not through the preview setting, because it isn't chosen per question. `toolConfig.askUserQuestion.previewFormat` is a query option, and whichever format you give it covers all `AskUserQuestion` questions in the session. Choose `"html"` and previews come as styled `<div>` fragments throughout. Choose `"markdown"` and they come as ASCII art and fenced code blocks throughout.

What varies from option to option is whether a preview exists at all. Claude attaches `preview` where a visual comparison is useful and leaves it off elsewhere, so your `canUseTool` callback should expect one format plus the occasional `undefined`.